# Support conversation: an extra condition blocks a key on Claude Platform on AWS

**Administrator:** I'm setting up a customer-managed encryption key (CMEK) on Claude Platform on AWS. Attaching it to the workspace fails, and I can't find a button to test the key first.

**Engineer:** There isn't one. Claude Platform on AWS has no **Verify** step, so attaching is where key problems show. Is the key enabled, single-Region, and in the same AWS account and region as the workspace?

**Administrator:** Yes to all of that.

**Engineer:** Does the principal you're signed in as have `kms:DescribeKey`, `kms:Encrypt`, and `kms:Decrypt` on the key?

**Administrator:** It does. I did edit the key policy, though. I added an `aws:SourceAccount` condition to both service principal statements, next to `aws:SourceArn`.

**Engineer:** That condition breaks it. Anthropic's calls to your key send only the source ARN. Take `aws:SourceAccount` out of both service principal statements.

**Administrator:** Should I drop `aws:SourceArn` too, to keep things simple?

**Engineer:** No, `aws:SourceArn` stays. Only the account condition goes.

**Administrator:** Suppose I fix that and it still refuses. Where do I look next?

**Engineer:** Go to CloudTrail in the key's account and find the `kms:` event that was denied. It tells you which principal made the call, and if the call was a cryptographic one, it shows the encryption context as well. Fix whatever it points to, return to the workspace, and click **Save** again.

**Administrator:** I removed the condition from both statements and clicked **Save**. The key attached.